**`kubernetes/chart/examples/` and the non-GKE platform values**

The folder `kubernetes/chart/examples/` in the self-hosted Claude Managed Agents release archive holds a complete values file for each kind of Kubernetes cluster. Outside GKE, `cma-values.yaml` sets `platform` to `eks` for Amazon EKS, `aks` for Azure Kubernetes Service, or `generic` for anything else. Each of the three requires the upstream Agent Sandbox controller with its extensions, plus a network plugin that enforces NetworkPolicy. Read the Amazon EKS example before adopting it, because it deletes a session's files after 7 idle days.

```yaml
platform: eks
```